The dashboard for a beekeeping-log assistant groups API failures by code. After a refactor, a blank category appears and fills with 400s, all on follow-up turns of conversations that the server is holding.

Those conversations are message threads, a Claude Messages API beta (header `message-threads-2026-08-12`). Some thread 400s have no `error_code`. Two examples are a continue request that lacks `previous_message_id` and a continue request that sends `system` or `tools`, even as `null`. Here the refactor dropped the ID:

```json
"thread": {"type": "continue"}
```

A valid continue request carries only the new messages, omits `system` and `tools`, and names the latest response:

```json
"thread": {"type": "continue", "previous_message_id": "<previous response id>"}
```

The dashboard and the error handler should both treat `error.details.error_code` as optional. When it is missing, those three fields are the first things to inspect.